Input tokens on a Claude API request may look high even though that request runs without thinking. A possible source is reasoning from turns before the change. Disabling thinking doesn't necessarily take it out of the context, and whatever remains can be charged as input. The content responsible is the set of earlier-turn thinking blocks still present in the conversation history.